The Meeting SDK Unreal Guide is a reference file in the partner-built Zoom plugin, a Claude plugin for planning, building and debugging Zoom integrations that lives in Anthropic's `knowledge-work-plugins` GitHub repository. Its stated scope is integration of the Unreal Engine wrapper for the Zoom Meeting SDK. That wrapper is exposed in two ways, through C++ and through Blueprint, and the guide covers both. The file sits at `partner-built/zoom-plugin/skills/meeting-sdk/unreal/unreal.md`.